**Why no other model answered a failed Claude API request**

Diagnosis starts with the response. A 400 from input or copyright validation never triggers fallback to another model, and neither does a 429 rate limit, a 529 overload, or a 500 server error. A 200 in which a model such as `claude-opus-5-5` declines in ordinary text doesn't trigger it either. That leaves the 200 with `stop_reason: "refusal"`, which is a safety classifier's decline and the only kind that does. Even there, server-side fallback skips the retry when the refusal's category is an excluded one.